**My script counts our Claude Managed Agents environments from one list call, and I'm not sure the number is complete.** I assumed the endpoint hands back everything in a single response. Doesn't it?

You shouldn't count on that. `GET /v1/environments`, the operation that lists environments (the reusable container templates that sessions refer to by `environment_id`), is paginated, so one response is one page of results and may not hold every environment. Two parameters control the paging: `limit` and `page`. To get a trustworthy total, have the script go through all the pages instead of stopping after the first response. If you only need one environment and already know its ID, skip listing and call `GET /v1/environments/{id}`.